# Operator runbook: Claude apps gateway changes in Claude Code 2.1.260

Claude Code 2.1.260 (September 3, 2026) included several changes to the Claude apps gateway. Work through the steps that match your deployment.

**Step 1. Check how your identity provider handles refresh.** Some identity providers (IdPs) return an id_token on refresh only when they are asked for the `openid` scope again. The release added `oidc.scope_on_refresh` to the gateway for those providers. It also improved the refresh-failure log to name the step that failed, which helps when you investigate a failed refresh.

**Step 2. Review `desktop` policy blocks.** These blocks hold policy keys for Claude Desktop. The gateway gained support for newer Claude Desktop keys, including these two:

```text
userPluginMarketplacesEnabled
userPluginUploadsEnabled
```

**Step 3. Check Claude Desktop versions across the fleet.** The gateway was changed to send `orgPluginSettings` in list form. Claude Desktop 1.15200.0 and later read that form, and older desktops ignore it. Machines on an earlier version need an update before `orgPluginSettings` affects them.

**Step 4. Proofread nested fields.** The release made the gateway refuse to start, naming the field, when a `desktop` policy misspells a field in a nested object of a `managedMcpServers` or `orgPluginSettings` entry. If startup fails after the upgrade, read the field name in the message.

**Step 5. On Amazon Bedrock, grant one more permission.** When a request is aborted, the gateway counts its input tokens. It formerly did so with a one-token request, and 2.1.260 switched to AWS's free CountTokens API. Grant `bedrock:CountTokens` so that the gateway can make the call. This step applies only to gateways on Amazon Bedrock.